**Worked example: revising a paragraph with Claude for Google Workspace**

Suppose that a company's admin has used the Google Admin console to deploy the Claude for Google Workspace add-on, which Anthropic announced as a public beta on October 6, 2026. The admin could have deployed it to the domain but chose selected groups, and a writer named Priya is in one of them.

Priya has a project report open in Google Docs and wants its opening paragraph shortened.

**She selects the paragraph and asks Claude to shorten it.** Through the add-on, Claude can read the open file and see what she has selected, so the selection shows which passage she means.

**An approval card appears.** Priya is in the default mode, "Ask before edits," in which each change is presented as an approval card. Claude waits for her approval.

**She approves.** Claude makes the change directly in the report. If her request had produced several changes, each one would have appeared as an approval card.

Later, Priya is chatting in Claude and wants a new slide deck. This job runs in the opposite direction and suits the Google Docs, Sheets, and Slides connectors, announced in beta on the same day. With a connector, she starts in Claude, and Claude creates and edits her Google files from the chat. If her company is on a Team or Enterprise plan, an Owner has to enable the connectors first.